For an authoritative account of the Claude Managed Agents API, a user of Anthropic's agent-building skill for Claude Code is directed to the official documentation at https://platform.claude.com/docs/en/managed-agents/overview. That documentation is named as the source of truth for the API in the closing line of the README for the anthropics/launch-your-agent repository, which is home to the launch-your-agent skill.